**Q: I'm syncing records into HubSpot and won't know which ones already exist. Is there a bulk create-or-update call, and how do the batch bodies differ?**

`POST /crm/v3/objects/{type}/batch/upsert` does this: it creates or updates records keyed on a unique property, and each input carries `idProperty`, `id` and `properties`. The hubspot-api skill's reference in Anthropic's claude-tag-plugins repository gives these bodies for the five batch POSTs, where `?` marks an optional field and each call takes at most 100 inputs:

```
batch/upsert   {inputs:[{idProperty, id, properties}]}
batch/read     {inputs:[{id}], properties, propertiesWithHistory?, idProperty?}
batch/create   {inputs:[{properties, associations?}]}
batch/update   {inputs:[{id, properties, idProperty?}]}
batch/archive  {inputs:[{id}]}
```

In `batch/read`, `idProperty` sits beside `inputs`, while in `batch/update` and `batch/upsert` it goes inside each input.